Early in a day-long session, a data-pipeline debugging agent on Claude Opus 5.5 received some messages that its developer later sees altered in captured requests. The diff does not flag them, and he suspects a bug in the tool.

The session had gone through the Claude API's own threshold compaction. Under preserved thinking, where Claude Opus 5.5's replayed `thinking` blocks must match the conversation that produced them, the check on `messages` restarts at the last threshold compaction block. Messages before that block are ignored. The migration script `prefix_diff.py` behaves the same way and states in its output when it compared from such a block, so he should look for that note.

The restart concerns `messages` only; changes to `system` or `tools` still count. It is also specific to the API's threshold compaction: client-side compaction that rewrites earlier turns is among the edits that break later blocks.